**Q: "Complex agent use cases" sounds vague to me. Could you give some concrete examples of what that means in practice?**

The 2026 State of AI Agents Report on claude.com uses the idea for work that requires coordination across systems, functions and decision points, and it offers three examples. One is customer intelligence that informs sales strategy. Another is contract lifecycle management that connects legal through procurement. The third is strategic planning agents that synthesize inputs from finance, operations and product teams. The report argues that companies identifying their highest-leverage complex use cases now can build capabilities and institutional knowledge while others are still focused on basic automation.